**MCP skills endpoint requirement on cloud providers**

MCP skills, the skills Claude Code loads from Model Context Protocol (MCP) servers, have an endpoint requirement on cloud providers: Claude Code must connect to the provider's own endpoint. They stay off when Claude Code connects through a Claude apps gateway. They also stay off when `ANTHROPIC_BEDROCK_BASE_URL` or a similar variable points at a proxy or an LLM gateway. Check this before setting `disableDirectMcpSkills` to `false` in managed settings.